For three weeks in a row, a bakery owner's automated sales recap has covered the same seven days. She had typed the exact dates into the instructions when she first tested it.

The cause is how Claude Managed Agents scheduled deployments work. A deployment's `initial_events`, the kickoff events that start the agent's work, are replayed verbatim on every run. A literal date written into that text is sent again each time, however many weeks have passed.

The kickoff text must therefore use relative dates, such as "today" or "the last N days as of this run", and never a hard-coded one. For her recap, "the last 7 days as of this run" does the job. Anthropic's launch-your-agent skill advises re-reading the kickoff text for hard-coded dates before sending the request that creates the deployment.